**An old tutorial told me to set `budget_tokens` to make Claude think. Which thinking style do models like Claude Opus 5.6 and Claude Haiku 5.5 use?**

They use adaptive thinking. Your tutorial describes extended thinking, the manual mode of earlier Claude models, which works through `budget_tokens`. With adaptive thinking, the model chooses how much to think, and the effort parameter guides that choice.

Claude Mythos 5.1, Claude Fable 5.2, Claude Opus 5.6, Claude Sonnet 5.6 and Claude Haiku 5.5 all use adaptive thinking. For the first four it is listed as always on, and Claude Haiku 5.5 is listed as "Adaptive" without that label. Default effort on the Claude API is `high` for Claude Mythos 5.1 and Claude Fable 5.2, and `medium` for the other three.